Two questions need answers in a tool's JSON schema: when and how should the tool be used, and what does each parameter mean? Developers who define tools as classes with the Anthropic Java SDK, passing them to `addTool(...)` on the beta `MessageCreateParams` builder, answer both with annotations from `com.fasterxml.jackson.annotation`. Usage guidance for the whole tool goes in `@JsonClassDescription`, above the class. Detail about an individual parameter goes in `@JsonPropertyDescription`, above that parameter.

```java
@JsonClassDescription("Look up the departure time of a train. Use when asked about a schedule.")
static class GetDeparture {

    @JsonPropertyDescription("The train number printed on the ticket")
    public String trainNumber;
}
```